**Q: My understanding is that `CLAUDE_CODE_AUTO_MODE_SERVER=0` stops doing anything in updated Claude Code once the February 2027 auto mode change lands. Correct?**

Correct, with one exception to act on. According to Anthropic's December 18, 2026 notice, from February 16, 2027, settings that turn off auto mode's server-side checks, such as `CLAUDE_CODE_AUTO_MODE_SERVER=0`, will no longer apply in Claude Code 2.1.345 or later. On self-hosted runners, however, you still need to remove these settings. Anthropic tells runner operators to remove `CLAUDE_CODE_AUTO_MODE_SERVER=0` so that actions aren't blocked, in addition to updating to Claude Code 2.1.345 or later.